**A setting added after the calls came back**

A developer sees several `tool_use` blocks in one Claude API response and decides that parallel calls are unwanted. Turning them off in the follow-up request that delivers the results changes nothing about the calls already made, because the option does not reach backward. It needed to be on the earlier request, the one that returned `tool_use`. The option in question is `disable_parallel_tool_use`, and late placement is the likely reason it seems ignored.